A wind turbine technician finds a worn part he has never seen before, and the engineer who knows it is hundreds of kilometres away. His supervisor, Tendai, wants an Android app that lets the engineer see what the technician sees and, on some jobs, keeps a record of what came up.

Field operations collaboration is the scenario for this case. It is the fourth of five high-level Android scenarios for the Zoom Video SDK in the `video-sdk` skill of the Zoom plugin, a partner-built Claude plugin in Anthropic's `knowledge-work-plugins` repository. On-site staff share their camera feed to remote experts, which puts the part in front of the engineer. The scenario also captures snapshots and logging using the event timeline. That capture is optional, so Tendai's app can include it for the jobs where a record is wanted and leave it out elsewhere.